**A Claude apps gateway that won't start after an allowlist edit**

If a Claude apps gateway for Claude Desktop on third-party (3P) stops starting after you add `$packageManagers` or an object entry (`host` with `tools` or `surfaces`) to the egress allowlist, check the key name. The gateway doesn't start with such entries under `coworkEgressAllowedHosts`, the older name. Moving them to `allowedEgressHosts` lets the gateway start, with a warning, and forward them. That move has a cost on Claude Desktop older than 19.28495.0, which disregards `allowedEgressHosts` and sees no list. There, Claude's built-in browser is unrestricted, while sandboxed shell commands and the Claude tab's Web Fetch connect to no host.